`access.json` is the file where the iMessage channel plugin for Claude Code keeps its access policy, meaning the rules for which senders get through to the assistant. Its full path is:

```
~/.claude/channels/imessage/access.json
```

The file does not have to exist. When it is missing, defaults apply: the direct-message policy is `dmPolicy: "allowlist"`, and the allowlist itself is empty.